**Worked example: breaking into an account with Crossbeam Skills**

Suppose a sales rep has a target account and no way in yet. The rep's team has added Crossbeam Skills, a Claude marketplace plugin (claude.com/marketplace/plugins/crossbeam-skills) that offers ready-made Claude Skills to partnership and go-to-market (GTM) teams. Three of its skills, as the listing describes them, apply to this situation.

**Step 1: understand the account.** The rep turns to `ecosystem-informed-account-brief`, which produces a structured brief enriched with Crossbeam's ecosystem intelligence. The brief covers partner overlap, ecosystem relationships and recent partner activity signals, so the rep can see how the company's partners relate to the account.

**Step 2: bring in a partner.** Breaking into an account is one of three goals that `crossbeam-co-sell-copilot` serves; winning and unblocking are the other two. For this rep, it finds which partner can help, works out the specific co-sell play, and drafts the outreach that sets the play in motion. Co-selling here means pursuing the account with that partner's help.

**Step 3: write the outbound emails.** For messages to the account, the rep can use `ecosystem-informed-outreach-writer`. It drafts outbound emails and sequences of 1, 3 or 7 emails for any sales, partnerships or GTM motion. A partner-angle or referral motion would suit this case. The same skill also handles cold, warm/intent, re-engagement, expansion and event follow-up outreach, among the motions its listing names.

By the end, the rep holds a brief, a co-sell play with its partner outreach, and a drafted email sequence.